For months, a podcast-hosting company has run a home-made pipeline script that scans Terraform plans and blocks any removal of its Anthropic workspace, federation rule or skill. An earlier build of the Anthropic Terraform provider created those resources, and the team assumes that nothing else guards them.

The provider has this safeguard built in. Resources such as `anthropic_workspace`, `anthropic_service_account`, `anthropic_federation_rule` and `anthropic_skill` take a `deletion_protection` argument. While it is on, the provider stops with an error instead of destroying or replacing the resource.

No edit is needed to enable it, because the default is `true`. That default also applies to resources created by an earlier provider build and to resources brought in by import.

Those four names are examples, so before retiring the script the team checks each resource's page on the Terraform Registry, which shows whether it has the argument.